**Q: I've been building a mod for Claude Code and its interface felt limited. Did 2.1.337 give mod authors anything new to work with?**

It did. Claude Code 2.1.337 added five interface features for mods, which can show their own panes and controls inside Claude Code:

- `overflowY="scroll"` became available for a mod's pane.
- `ui.key` gained unbound chords.
- A running `Progress` got a spinner.
- File paths in a mod's Markdown became clickable.
- Picture cards arrived: in the terminal, a `Button` can hold `Box` and `Image` elements as one control.

The picture card feature is described for the terminal specifically. The same release also improved mod panes: tabs keep their scroll place, tabs that don't fit are counted (`+5 more`), and PgUp and PgDn scroll while a text field has focus.